**`url_not_allowed` vs `url_not_accessible`: I've been lumping them together as "site refused us". Wrong?**

Yes, split them. In Claude's web fetch tool, `url_not_accessible` means the attempt to get the content failed with an HTTP error. `url_not_allowed` means the URL was blocked by a rule. The rule may come from domain filtering, which includes your organization's settings as well as the `allowed_domains` and `blocked_domains` fields. It may instead be an Anthropic-side restriction, such as a private address, `robots.txt`, or a URL that appears to contain a credential you did not provide. In that credential case, including the URL in a user message makes it fetchable. Both codes arrive as an `error_code` in the body of an HTTP 200 response.